Priya, a graduate student, downloaded Claude Duet for Mac and launched it straight from the file she downloaded. Now the app is asking to be moved to Applications.

That request means the app is running from the download, where it can't update itself. To move it, she does the following:

1. Click "Quit and show in Finder."
2. Drag the app to Applications. If the Mac asks for an administrator's password, drag it to the home folder instead.
3. Open the app again.

The normal installation avoids this prompt. On a Mac with Apple silicon and macOS 26.5 or later, she opens the downloaded file, drags Claude Duet to Applications, opens Claude Duet from Applications, and signs in.